**Q:** Can I branch on `error_description` to show a different message for each `access_denied` cause in Claude linked billing?

**A:** Only partly. In Claude Platform OAuth linked billing (beta), four causes share the text `the user declined the request`: the person clicked **Cancel**, the approval page had no organization to offer, your **Who can link** setting blocks linking, or your app isn't live and the person isn't a test user. That string can't tell you which one happened, so say only that linking didn't complete.

The one text worth a branch is `the request cannot be approved for this organization`. It means the organization that the person selected can't approve your app. Ask them to select another.